**Why would both my attach call and my create-workspace call come back with an error about a "BAA"?**

Both Admin API requests can return `baa_confirmation_required`: attaching a customer-owned bucket to an existing workspace, and creating a workspace with the bucket already attached. The code means your organization has a Business Associate Agreement (BAA).

The fix for Enterprise Frontier Safeguards (EFS, in beta) happens in the Claude Console. Turn on EFS there and select the checkbox about protected health information.

As for what the failed calls left behind, a Create Workspace request that returns this code doesn't create the workspace. A failed attach request changes nothing unless its `message` lists changes that were saved.